New hires at a biotech startup keep asking the IT lead what they may hook up to the standalone Claude Science desktop app. She has been answering from a spreadsheet that she updates by hand.

The Compliance API endpoint `GET /v1/compliance/organizations/{organization_id}/settings` returns the settings currently in force, so it can replace the spreadsheet. Six Boolean settings answer her questions:

- `claude_science_custom_connectors_enabled`: members can add custom connectors in the app.
- `claude_science_custom_skills_enabled`: members can add custom skills in the app.
- `claude_science_modal_enabled`: members can connect Modal cloud compute in the app.
- `claude_science_scientific_model_endpoints_enabled`: members can use scientific model endpoints in the app.
- `claude_science_memory_enabled`: memory is on in the app.
- `claude_science_ssh_hosts_enabled`: members can use SSH hosts with Claude Science.

The values describe the organization. Limits that come from a member's role are not reflected, so an individual hire may be more limited.